Updating and listing a Zoom meeting's registration questions differ in which scope suffixes are listed. In the granular OAuth scopes reference of the Zoom plugin for Claude, the update endpoint has `meeting:update:registration_question` with both `:admin` and `:master` variants, whereas the list endpoint has `meeting:read:list_registration_questions` with `:admin` and no `:master`. Two neighboring tasks match the update endpoint in having both suffixes: getting the meeting invitation, under `meeting:read:invitation`, and creating invite links, under `meeting:write:invite_links`.